**Six tools for contract search and obligations**

One search tool and five tools named for contractual obligations make up a set of six that Claude can call for Ironclad work. The search tool is `conversational_search`. The obligation tools are `create_obligation`, `get_obligation`, `list_obligations`, `list_obligation_types` and `update_obligation`. Managing obligations depends on having Ironclad's Obligations add-on. Together these six form the complete tool list shown on the Claude marketplace page for Ironclad Contracts.